**Claude's scheduled summary flagged something I want to dig into. How do I ask it a follow-up?**

Reply under the post and mention `@Claude` in your reply. That's how you follow up on any post from a Claude Tag routine, whether it's a standup summary, a weekly digest, or a pull request update. For example:

```text
@Claude which of these open threads is waiting on me?
```

The method doesn't depend on where the routine was created. Routines set up inside a thread usually report in that thread, while those set up at the channel's top level usually post a short announcement with the work threaded below. In both cases, put your reply under the routine's post and include the mention.